**Questions and answers on adding Zoho Projects to Claude**

**Where is the Zoho Projects connector found?**
Anthropic's Claude marketplace lists it under the name Zoho Projects, at claude.com/marketplace/plugins/zohoprojects. It is an MCP connector, meaning that it supplies tools to an AI assistant over the Model Context Protocol (MCP).

**How is it added?**
The listing carries an "Add to Claude" link, which opens in a new tab.

**What is it for?**
Its stated purpose is to let users control Zoho Projects data and task operations through MCP tools.

**How many tools does it provide, and what are they called?**
There are four. In the order listed, they are `ZohoMCP_executeTool`, `ZohoMCP_getFeatures`, `ZohoMCP_getSchema` and `ZohoMCP_listTools`.

**Can the connector change anything in Zoho Projects?**
Yes, on one condition. The listing's wording is: "With the required permissions, it can also create, update, assign, and manage projects, tasks, milestones, and time entries."

**Which records do those changes cover?**
Four kinds are named: projects, tasks, milestones and time entries. Setting up a new project, updating a milestone, assigning a task and creating a time entry are all examples of work that the connector can do when the required permissions are present.